Disabling the mechanism is a pre-climb test for an eval on a Claude-powered app. The mechanism is whatever the hill-climb intends to tune and the score supposedly depends on, such as a memory store the agent writes to or a tool it should call. Switch it off and run the eval again. A score that barely drops means the eval is not measuring that mechanism, and no amount of tuning on it will show up in the result.